Imagine a project that uses both direct Messages API calls and Managed Agents, and wants Claude Opus 5.6 at fast speed in each. Claude Models on Google Cloud (Google managed) covers only the Messages API half. The Claude API and Microsoft Foundry cover neither half, as they list no fast mode (the faster inference configuration) for this model. The platform that lists fast mode on Claude Opus 5.6 for both APIs is Claude Models on Google Cloud (Anthropic managed).